**Update Google-Managed Project Data Controls** is a beta POST endpoint in the Claude API for the data controls of a Google Cloud project that uses Claude on Google Cloud's Agent Platform. It can turn a control on or off, or change the encryption key or storage bucket set for a region. Controls and regions omitted from the request stay as they are.

```
POST /v1/organizations/providers/google/projects/{project_number}/data_controls
```